An open-source note-taking plugin lets each user pick whichever cloud they already pay for. Its maintainer wants default models that handle reasoning from earlier turns consistently, wherever the request goes. The relevant Claude Platform feature is preserved thinking, which governs whether a model can use the thinking blocks your code returns from previous turns.

Three models have it in the Messages API on every listed platform: Claude Opus 5.5, Claude Sonnet 5.5, and Claude Haiku 5.5. That covers the Claude API, Amazon Bedrock, Amazon Bedrock (bedrock-runtime), Claude Platform on AWS, Claude Models on Google Cloud in both its Anthropic managed and Google managed forms, and Microsoft Foundry whether hosted on Anthropic or on Azure.

Those three make suitable defaults. The plugin should send assistant turns back unmodified and only append to a conversation, because changing `system`, `tools`, or an earlier message can produce a 400 error.